**Pointing Claude Code at a proxy server**

When Claude Code's network connections need to go through a proxy, the proxy server is named in an environment variable. Claude Code has one variable for each kind of proxy: an HTTPS proxy server goes in `HTTPS_PROXY`, while an HTTP proxy server goes in `HTTP_PROXY`. Both names are uppercase, and they differ only by the letter `S`.